**`AnthropicBedrock` no longer assumes `us-east-1`**

`AnthropicBedrock` is part of the Anthropic Python SDK, and its handling of a missing AWS region changed in v1.0, released August 20, 2026. Before that version it defaulted to `us-east-1` when no region was configured. From v1.0 onward it raised an error in that case, so an application that had relied on the default needed to configure an AWS region itself.